An IT administrator at an accounting firm, Oluwaseun, notices that captured content from staff using the Claude add-in for Microsoft 365 is much shorter in the telemetry collector than content from Claude Desktop tasks. He plans to set one very large limit for everything.

The relevant managed-configuration key in Claude Desktop on 3P (third-party deployments) is `otlpAttrMaxChars`, the "Telemetry attribute length limit", available since version 2.31226.0. It sets the maximum length in characters of captured content and accepts 256 to 15,000,000.

The Claude add-in for Microsoft 365 treats it differently. When the key is unset, the add-in uses 4,000 characters, while tasks and Code sessions use 61,440. The add-in also counts values above 32,000 as 32,000. If Oluwaseun sets 100000, tasks and Code sessions get 100,000 characters and the add-in gets 32,000.